# Questions and answers: MCP servers and auto mode in the Claude Agent SDK for TypeScript

MCP is the Model Context Protocol, through which servers give an agent tools. Auto mode is the `auto` permission mode of a Claude Code session.

**Our SDK MCP server called `claude-in-chrome` stopped connecting after an upgrade. Why?**
Version 0.3.321 tied an SDK MCP server with that exact name to the organization's Claude in Chrome policy. In an organization whose policy denies Claude in Chrome, the server is not connected.

**Can an MCP task run in the background of an SDK session?**
Yes, from version 0.3.319. Set `CLAUDE_AUTO_BACKGROUND_TASKS=1` and use streaming input. Such a task can be recognized by `task_type` `"mcp_task"`.

**Does that work on every provider?**
No. MCP task support in SDK sessions excludes Bedrock, Vertex and Foundry.

**Which auto mode settings have TypeScript types?**
Version 0.3.312 added four keys to the `Settings` type: `autoMode`, `skipAutoPermissionPrompt`, `useAutoModeDuringPlan` and `permissions.disableAutoMode`. Only the last one sits under `permissions`.

**Is there a typed setting for writes outside the working directories?**
`permissions.blockWritesOutsideWorkingDirectories` joined the `Settings` type in version 0.3.314, after the auto mode keys.

**Why do some subagent reports in auto mode come back with no text?**
Version 0.3.321 changed queued subagent reports to share one model call in auto mode. Each one keeps a separate message and result. Only the final report escapes the pattern of an empty `result` with `num_turns: 0`.